A fraud operations lead at a marketplace company has spent months tuning his own set of rules for deciding when a new seller is too risky. Raw signals about a seller's phone number or email address help, but what he really needs to see is how those signals measure against his team's rules, and exactly which rules a given case set off.

The Trustfull connector for Claude supports this when a custom risk model is configured. In that case Claude can retrieve the model's rules and apply them to Trustfull results, producing a clear assessment of the risk along with which rules were triggered. The condition matters: this rule-based assessment depends on a custom risk model having been configured. Trustfull is a fraud intelligence platform whose results come from phone number, email address and IP address signals, and the connector brings those results into Claude.